The owner of a small marketing agency has just approved the firm's first AI agent. He asks the office manager to write down some ground rules, and she needs to know what the document should cover.

Anthropic's "Zero Trust for AI agents" guide supplies the list under its Foundation tier, the minimum viable security for smaller deployments or initial implementations. The AI governance capability there is documented acceptable use and incident response policies.

Four items make it up. The policies define acceptable AI use cases and prohibited activities. They establish incident response procedures that address agent compromise. They document who approves agent deployments. They also address Shadow AI, where employees use large language models (LLMs) without IT approval.

The guide gives a reason to write these early: many organizations find out during incidents that their existing policies give inadequate guidance for agentic systems.